Whether a company has five Claude organizations or none, it submits a single application when its software vendor sends it to Anthropic's Verification Portal to apply for the beta Enterprise Frontier Safeguards program. Five organizations don't mean five submissions, because the application is made for the whole company. Having none doesn't block the process either: after opening the vendor's link, the applicant creates an organization, and since individual accounts aren't able to apply, the option to pick there is **Company or organization**.